**Claude Science desktop app on Windows: corporate networks**

The Claude Science desktop app on Windows follows the proxy configured in Windows proxy settings. It also trusts corporate root certificates that are installed for the whole computer. Because it takes both from Windows, most managed PCs need no Claude Science configuration to work on a corporate network. The app has closed: access ended on December 16, 2026 (January 8, 2027 for Enterprise), and Claude Science is now in Claude.